A controller with dozens of company wallets does not want to click through every collapsed panel to find the ones holding staked or lent funds. He would like those wallets open from the start.

The tres-asset-balance-validation skill in the TRES Finance plugin for Claude Code validates TRES balances against DeBank and renders an interactive HTML report with collapsible wallet cards. Its layout rules say that any wallet card containing DeFi positions (LP, staking or lending holdings) should be auto-expanded, so the positions are immediately visible. The mechanism is the HTML `open` attribute on the card's element:

```html
<details open>
```

When the controller loads the HTML report, each wallet with positions already shows its purple DeFi Positions box at the top of the card, above the regular tokens table.